The `sim_finalize` prompt, stored at `clinical-trial-forecast/prompts/sim_finalize.md` in the anthropics/life-sciences GitHub repository, belongs to the Clinical Trial Forecast skill, which estimates the probability that a registered clinical trial meets its goal. The prompt casts Claude as a quantitative scientist working with a Monte Carlo simulation that has already been accepted. Claude's job is to produce the publication-grade description that the report will present: every stage of the architecture with its mathematics, every parameter with its evidence anchor, the standard forecast figures and the summary statistics.